Someone who wants to get better at working alongside AI, and not only to understand the technology, is looking for training in human-AI collaboration. Claude Academy offers this in the course called "AI Fluency: Framework & Foundations". The stated focus there is building meaningful collaboration with AI rather than just learning about AI technology.